**Telling organization-wide settings from group-based settings in Claude Code**

A Claude Enterprise organization serves Claude Code managed settings in one of two ways: the organization settings for all members, or settings chosen by RBAC Group membership. The beta Claude API endpoint Get Claude Code Managed Settings Configuration reports which way is active through a small object such as `{"type": "organization"}`, whose only other possible `type` value is `rbac_groups`. That object is the value of the response's `mode` field.